Parsing `event:` and `data:` lines, tracking content blocks and coping with `ping` events all fall to the developer's own code when an application calls the Claude Messages API directly and streams the response as server-sent events. That work comes with a direct API integration. For streaming mode, Anthropic's advice is to use one of its client SDKs, such as the Python or TypeScript SDK.